**Which relinks can I see coming and schedule ahead of time?**

Two, for Linked billing customers whose connection has a refresh token (they approved `offline_access` through Claude Platform OAuth, which is in beta).

The first is age. A refresh token expires after 1 year, so plan to link the customer again as that date gets close.

The second is a change you make yourself: replacing your app's operator service account, the service account that your back end authenticates as. That change calls for a relink of each such customer whose OAuth tokens you use.

Both events follow the procedure for connections with a refresh token, which is an unlink followed by a new approval. Billing through the connection is stopped between the unlink and your successful code exchange.